**The `page` parameter on List Sessions**

`page` is the optional string query parameter that carries a pagination cursor on `GET /v1/sessions`, the Claude API's List Sessions endpoint (Managed Agents beta). The cursor is opaque and comes from a previous response. Passing that response's `next_page` value moves forward, and passing its `prev_page` value navigates backward. Here `NEXT_PAGE` holds a saved `next_page` cursor.

```bash
curl "https://api.anthropic.com/v1/sessions?page=$NEXT_PAGE" \
    -H 'anthropic-version: 2026-10-21' \
    -H 'anthropic-beta: managed-agents-2026-04-01' \
    -H "Authorization: Bearer $ANTHROPIC_API_KEY"
```